**Quick rundown of Claude Platform on AWS, please. Who runs it, and what should I know before integrating?**

Anthropic operates it. Claude Platform on AWS is a route to Claude through AWS, separate from Amazon Bedrock, which is partner-operated.

Three details affect an integration. Claude Managed Agents is available on it. Messages and Token Counting requests can be up to 32 MB, below the first-party Claude API's 128 MB, and the platform's documentation has the current value. Responses also carry two request identifiers: the standard `request-id` header and an AWS request ID in `x-amzn-requestid`, so code that records request IDs should expect both.

Feature availability differs among cloud platforms, so check the platform's page for anything else you depend on.